**We run services in Ruby, Java and Go. How does "no summary" look in each SDK after a compaction pause?**

With `pause_after_compaction` enabled on the `compact_20260112` edit (Claude Messages API, beta header `compact-2026-01-12`), the API pauses even when it has no summary to return. That happens if the API wrote none or if safeguards blocked it. The `compaction` block is still there, with empty content:

| Language | Empty value |
| --- | --- |
| JSON | `null` |
| Python | `None` |
| Ruby | `nil` |
| Java | `Optional.empty()` |
| Go | `""` |

The field is named `content`, or `Content` in C# and Go. Whichever language sees the empty value, nothing exists to stand in for the earlier conversation, so the service must keep its original messages when it continues.